A bioinformatician at a small biotech startup has a bare Linux server and wants his pipelines to run in containers. He needs to know what to install and how to let his own account use it.

Docker is the answer given for Linux in the installation guide of the nextflow-development skill, which belongs to Anthropic's bio-research plugin. The guide sets up Docker for Nextflow with these commands:

```bash
sudo apt-get update && sudo apt-get install docker.io
sudo systemctl enable --now docker
sudo usermod -aG docker $USER
# Log out and back in
```

The first line refreshes the package lists and installs the `docker.io` package. The second enables the Docker service and starts it immediately. The third adds the current user to the `docker` group. After running them, he must log out and back in.